# Troubleshooting a plugin.json That Fails Validation

Claude Code validates a plugin's manifest, `.claude-plugin/plugin.json`, when the plugin loads. The checks fall into three levels, which also make a workable order for debugging.

**Step 1: Check the syntax.** The file must be valid JSON with no syntax errors, and each field must have the correct type.

**Step 2: Check the fields.** `name` must be present and validly formatted. `version`, if present, must follow semantic versioning. Paths must be relative with a `./` prefix, and any URLs must be valid. The manifest reference in Anthropic's plugin-dev plugin lists four common errors:

| Problem | Wrong | Fix |
|---|---|---|
| Name contains spaces | `"My Plugin"` | `"my-plugin"` (kebab-case) |
| Absolute path | `"/Users/name/commands"` | `"./commands"` |
| Missing `./` | `"hooks/hooks.json"` | `"./hooks/hooks.json"` |
| Not semantic versioning | `"1.0"` | `"1.0.0"` (MAJOR.MINOR.PATCH) |

Four rules apply to every path in a component field. A path must be relative, must start with `./` (meaning relative to the plugin root), cannot use `../` to reach a parent directory, and must use forward slashes even on Windows. Under these rules `"./src/commands"` is valid, while `"commands"`, `"../shared/commands"` and `".\\commands"` are not.

**Step 3: Check the components.** Referenced paths must exist, hook and MCP configurations must be valid, and there must be no circular dependencies.

**Step 4: Look for duplicate names.** Claude Code loads components from both default and custom locations and registers all of them without overwriting. Name conflicts cause errors, so compare component names across every folder the plugin uses.